How does a client see that a rubric-graded run in Claude Managed Agents was stopped by hand? If an outcome (begun with `user.define_outcome`) is active when `user.interrupt` is sent, the interruption shows up in the evaluation record: the `span.outcome_evaluation_end` event carries `result: "interrupted"`. Do not wait for that marker when the session is sitting at its budget cap. A session paused there accepts the interrupt without acting on it, and no `"interrupted"` result follows from it.